Writing firewall rules for a new machine, Tomás notices that the self-hosted Agent Proxy for Claude Code opens two ports, and he wonders whether both should face the runners.

They have different jobs. The listener, set by `SELF_HOSTED_AGENT_PROXY_LISTEN_ADDR` (default `:8080`), is where runners and sessions connect, treating it as an HTTPS proxy. The health listener, set by `SELF_HOSTED_AGENT_PROXY_HEALTH_ADDR` (default `:8081`), serves status checks and must use another port than the listener.

The health listener speaks plain HTTP, so it is best kept on the loopback address:

```
SELF_HOSTED_AGENT_PROXY_HEALTH_ADDR=127.0.0.1:8081
```

If Tomás needs to check it from other machines, he can instead make it reachable only from his monitoring, his probes, and his load balancer's health checks.